**Q: Any dev tooling bundled with the plugin-dev hook-development skill?**

A: Three utility scripts, all in the skill's `scripts/` directory. The hook-development skill belongs to the plugin-dev toolkit in Anthropic's claude-plugins-official repository, and it offers these scripts as development tools for Claude Code hooks, which are scripts that run in response to Claude Code events. `validate-hook-schema.sh` validates the structure and syntax of `hooks.json`. `test-hook.sh` tests hooks with sample input before deployment. `hook-linter.sh` checks hook scripts for common issues and best practices. These are separate from the working sample hooks, which the skill keeps in `examples/`.